`/employment-legal:investigation-memo` is a skill in the Employment Counsel plugin (`employment-legal`), which Anthropic publishes in its claude-for-legal GitHub repository. It does one of two jobs. It drafts the first cut of a privileged investigation memo, working from the investigation log, or it updates a draft that already exists once new data has been added. Like every output of the plugin, the memo is a draft for attorney review and not a legal conclusion.